A procurement analyst at a hotel group has been handed a shortlist of companies that could take over guest calls and messages. One name on it is unfamiliar, and she wants to know who the company is and what its automation runs on before she books a meeting.

The company is Humach, whose name stands for "humans + machines." According to the Claude customer case study on Humach, it is a customer experience (CX) solutions provider with over 35 years in the field. Humach uses Claude in Amazon Bedrock, the Amazon service that gives access to various large language models. Claude powers Humach's AI-assisted agents and its digital workers, which handle customer interactions across multiple channels. The case study describes the result as a one-stop solution for customer experience management, so her notes can list Claude in Amazon Bedrock as the underlying technology.